**I want my Claude Code hook to tweak one argument of a tool call before approving it. Do I just send back the field I changed?**

Send back every field. In a `PermissionRequest` hook, the `updatedInput` field of the `decision` object changes the tool's input parameters before the tool executes, and it swaps out the whole input object instead of merging into it. Suppose the Bash call arrived with both `command` and `description` in `tool_input`. If you change `command`, put `description` in `updatedInput` too.

Two more conditions apply. `updatedInput` is only for decisions whose `behavior` is `"allow"`. Claude Code also checks the rewritten input against deny and ask rules again, so your edit is not a way past those rules.